**Having law firm review prep waiting each month in Claude Cowork**

The variance table and talking points should be ready ahead of a partner review instead of built the night before. Claude Cowork can run a custom `/counsel-spend-review` skill on "the 1st of each month at 8am" for "every firm on the panel", writing both outputs to "a subfolder named for the firm". Access to a local folder requires the computer to be on and awake and the Claude desktop app to be open. The feature is a scheduled task, created by asking Claude or by opening Scheduled in the sidebar.